# Blameless review: the tool call that ran twice

**System:** a self-hosted Claude Managed Agents server on Docker Compose. A sandbox is where a session's tools run, and on this server it is a container.

**Summary:** An administrator suspected that code in a session's sandbox was compromised and killed the container at once. A new sandbox then repeated the same tool call.

**What was right.** Stopping the sandbox by hand was justified. Compromised code can freeze the sandbox's worker and keep running with the sandbox's network access, so a pause isn't a guaranteed stop. Suspected compromise is one trigger for a manual stop, and a session that is still `pausing` after a minute is the other. The command was also correct for Docker Compose:

```bash
docker kill $(docker ps -q \
  --filter label=cma-server.session=sesn_local_011CZkZAtmR3yMPDzynEDxu7)
```

**What was missed.** The session's own agent, a coordinator in this case, hadn't been paused. That pause has to come before the kill, because without it a new sandbox can repeat the tool call.

Nobody discussed the session's files either. Had the session already ended, the stop could have deleted them. Copying first avoids that, but the sandbox's code runs for as long as the copy does. Memory edits that the worker hadn't uploaded are lost in a manual stop.

**Second attempt.** The administrator paused the agent, killed the container, and force-stopped the work item (the session's entry in its environment's queue) with the Python SDK. Doing so ends the worker's token for the session:

```python
client = Anthropic()

work = client.beta.environments.work.stop(
    "sesn_local_011CZkZAtmR3yMPDzynEDxu7",
    environment_id="env_local_01595EKxaaTTGwwY3kyXdtbs",
    force=True,
)
print(work.state)
```

The state read `stopped`. A deleted session would have returned a `404` error. The team then revoked and replaced each credential that the sandbox could read.

**Action item:** make "pause the session's own agent" the first line of the on-call checklist.